**My impression is that TAMKO is up against much bigger rivals and sees Claude as a way to keep pace. Fair reading?**

Yes. David Humphreys, CEO of roofing shingle maker TAMKO Building Products, said the company competes against firms many times its size. He credited its staying competitive to using automation and data for 25 or 30 years, and said of AI, "This is how we keep competing with scale." In his account, Claude lets TAMKO analyze complexity in its manufacturing systems that would have taken many people years of work, if the company could have done it at all.